Flashcard hints in a language-learning app arrive slowly because Claude Opus 5.5 deliberates over easy vocabulary. The developer's instinct is to sprinkle phrases like "keep it breezy" through the prompt, with unpredictable results.

Under adaptive thinking, Claude decides for each request whether to reason and how deeply. The better control is effort, a setting with the levels `low`, `medium`, `high`, `xhigh` and `max`. Effort levels are calibrated, while prompts are sensitive to exact words. Lowering effort comes first.

If wording is still needed and one phrasing does nothing, a more direct one is the fix, such as ending the user message with `Answer directly without deliberating.` Two cautions apply. Asking for less thinking can lower quality on tasks that need it. On Claude Fable 5.2, Claude Sonnet 5.5 and Claude Haiku 5.5, a prompt doesn't reliably reduce thinking, so lower effort there.